**Two conflicting errors on the same refusal token**

One error demands that the partial response be continued, and another says that continuing isn't available. A developer caught between them has a token that no retry will redeem. The first requirement comes from server tools having run, and the second from an output format or a forced tool on the same request. In fallback credit (Claude beta `fallback-credit-2026-07-01`), the way out is to throw the token away. Pass the error or the expense on to the caller, since a tokenless retry repeats and recharges those server tools.